Leila, a product manager, is estimating how much work it would take to wrap Zoom's account-level features in her company's admin console. She asks how many calls there are and how they are grouped.

The Zoom plugin, a partner-built Claude plugin in anthropics/knowledge-work-plugins, answers this in its Accounts reference, `references/accounts.md`. As inventoried there, the Zoom Accounts API has 59 endpoint operations across 46 path templates, grouped under 6 tags:

| Tag | Operations |
|---|---|
| Accounts | 11 |
| Dashboards | 26 |
| Data Requests | 5 |
| Information Barriers | 5 |
| Roles | 8 |
| Survey Management | 4 |

Operations outnumber path templates because some paths accept several methods; `/accounts/{accountId}/settings` takes both `GET` and `PATCH`. Leila notes that Dashboards is the largest group and Survey Management the smallest.